**SEP-1302's on-ramp for getting involved in MCP**

SEP-1302, a Final Model Context Protocol (MCP) proposal created on 2025-08-05 and kept as a historical record, describes four steps for community involvement:

1. Join the Discord, follow the conversation in relevant Interest Groups (discussion groups), attend live calls and participate.
2. Offer to facilitate calls, and contribute use cases to SEP proposals and other work.
3. Once comfortable contributing to deliverables, contribute to Working Group work.
4. Continue for a period of time, get noticed by Working Group maintainers, and be nominated as a new maintainer.